Launch timing and context-window size on Claude Platform on AWS both mirror the first-party Claude API. A new Claude model typically appears on the AWS offering on the same day as its first-party launch. Once there, its context window is identical in size to the one it has on the first-party API, so the per-model limits apply to both.